**Q: I'm new to this. My manager wants one Claude agent that our whole project group works with, instead of each of us chatting separately. What do people usually set that up with?**

What your manager is describing is a multiplayer agent, an agent that works with several teammates in a shared collaboration space. There are lots of ways to configure one, and Claude Academy's course on human-agent teams names the two most common: Claude Tag and the Claude Managed Agents API. With Claude Managed Agents, Claude can run an agent that has its own tools and memory. Neither option is mandatory, since other setups exist. In the course's two-week checklist, configuring the agent comes right after picking one space, three to five people and one agent.